**Three or four skills: the point where sharing makes sense in Claude Cowork**

Three or four skills, plus the connectors that matter, mark the stage at which a homegrown package is worth passing to colleagues. Most teams get there gradually. The most repetitive task receives the first skill, and more skills follow one at a time. In Claude Cowork, the package that grows this way is the team's own plugin.